A freelance web developer had been using Claude Code for a few months and wanted to package her own add-ons for it, but she had never seen a complete one and did not know which kinds of extension were possible. She needed one reference that showed them side by side.

Anthropic's claude-plugins-official repository on GitHub holds such a reference at `plugins/example-plugin`. Its README calls it "A comprehensive example plugin demonstrating Claude Code extension options." The options it covers are three: skills, kept in `skills/`; commands in the legacy `commands/` layout; and MCP servers, which connect external tools through the Model Context Protocol and are configured in `.mcp.json`. She could open that folder and read a sample of each option before choosing which ones her own plugin needed.